A nightly fleet-maintenance agent for a bike-share operator runs on a schedule, executes code on the company's own machines and pings the backend through callbacks. Its developer wants the agent to keep working while tool calls are open, without losing any of that setup.

Async tools in Claude Managed Agents (beta, header `managed-agents-2026-04-01`) work with permission policies, session budgets, subagents, advisors, workflow runs, defined outcomes, MCP servers, web fetch, scheduled deployments and OpenTelemetry spans. Many of these have their own rules under async tools.

The schedule is covered, and two parts of the setup need action. Self-hosted sandboxes are supported, but the worker must be updated first. Session webhooks are supported, but a call might get no webhook, so the backend shouldn't rely on webhooks alone to learn about every call.